Hyun-woo, an indie game developer, moved his bug-tracking server to a new web address. Claude still points at the old one, and he has been looking through the menus for a way to change it.

His bug tracker is linked through a custom connector, a connection from Claude to a remote MCP (Model Context Protocol) server. To edit a custom connector, you need to remove it first and then re-add it with the updated details. On his Pro plan, Hyun-woo selects the connector in the "Connectors" section, opens its three-dot menu, selects "Remove," and follows the prompts. Then, on the connectors page, he clicks "+ Add" and "Add custom connector," enters the new URL including any path, checks the name and sign-in method, and clicks "Add."